**AI Fluency for Scientists: what can I actually do once I finish it?**

The Claude Academy course AI Fluency for Scientists (beta) lists three abilities that you should have by the end:

- **Analyzing sensitive data with help.** You learn how to get assistance with the analysis without sharing the data itself.
- **Getting answers you can check.** You learn to ask for responses that show the code, the assumptions and the sources.
- **Delegating a workflow.** You learn to hand off a whole workflow and then test whether you can trust what comes back.

The course is written for working life scientists at the bench, in computational work or in the clinic, and it assumes no prior AI experience.